**One session from joining to leaving: a Zoom Video SDK for Windows timeline**

This is one possible course through a session, using methods from the Windows API reference in the Zoom plugin for Claude (Anthropic's knowledge-work-plugins repository). `sdk` is an initialized `IZoomVideoSDK*`, and `hwnd` is a window handle.

**Joining.** `joinSession(context)` enters the session and returns an `IZoomVideoSDKSession*`. Code that needs the current session later can fetch it with `sdk->getSessionInfo()`.

**Reading the session.** `getSessionName()`, `getSessionID()` and `getSessionPassword()` each return a `const zchar_t*` string. People come back as user objects: `getMyself()` and `getSessionHost()` return an `IZoomVideoSDKUser*`, and `getRemoteUsers()` returns an `IVideoSDKVector<IZoomVideoSDKUser*>*`.

**Setting up audio.** The `IZoomVideoSDKAudioHelper` lists devices through `getMicList()` and `getSpeakerList()`, and `selectMic(deviceId, name)` and `selectSpeaker(deviceId, name)` pick among them. `startAudio()` connects, and `muteAudio(user)` and `unmuteAudio(user)` silence or restore a user.

**Checking the camera.** On `IZoomVideoSDKVideoHelper`, `getNumberOfCameras()` gives a `uint32_t` count and `getCameraList()` an `IVideoSDKVector<IZoomVideoSDKCameraDevice*>*`. `switchCamera(deviceId)` changes device and `rotateMyVideo(rotation)` rotates the output, both returning `bool`. A preview call shows the local video.

**Leaving.** `stopAudio()` disconnects audio. `leaveSession(end)` leaves or ends the session and returns `ZoomVideoSDKErrors`.

```cpp
IZoomVideoSDKSession* session = sdk->joinSession(context);
IZoomVideoSDKAudioHelper* audio = sdk->getAudioHelper();
IZoomVideoSDKVideoHelper* video = sdk->getVideoHelper();

audio->selectMic(deviceId, name);
audio->startAudio();
video->startVideoCanvasPreview(hwnd, aspect, resolution);
// later
video->stopVideoCanvasPreview(hwnd);
audio->stopAudio();
sdk->leaveSession(end);
```